**Producing an Excel file with the Claude API**

Having Claude generate an Excel workbook with an Agent Skill takes two additions to a Messages API request: the Skill, named in `container`, and the code execution tool that Skills run through, named in `tools`. The example below, written for the Anthropic Python SDK, uses `claude-opus-5-6` with `max_tokens=4096`:

```python
response = client.messages.create(
    model="claude-opus-5-6",
    max_tokens=4096,
    tools=[{"type": "code_execution_20250825", "name": "code_execution"}],
    container={
        "skills": [{"type": "anthropic", "skill_id": "xlsx", "version": "latest"}]
    },
    messages=[
        {"role": "user", "content": "Create an Excel file tracking monthly expenses"}
    ],
)
```

The pre-built Skill for this job has type `anthropic` and the short ID `xlsx`.